Commit messages are the target of a small Rust command-line tool that a game studio's build engineer is writing: it reads a diff and asks Claude for a summary. The studio buys Claude through Azure, so she starts by hunting for a second crate dedicated to that platform.

In Anthropic's Rust SDK, support for Claude in Microsoft Foundry is switched on as a feature of the `anthropic` crate itself. The feature is named `foundry`. The setup also adds `tokio` with the `macros` and `rt-multi-thread` features:

```bash
cargo add anthropic --features foundry
cargo add tokio --features macros,rt-multi-thread
```

Those two commands are the base installation. If the tool will authenticate with Microsoft Entra ID, she runs one more:

```bash
cargo add anyhow azure_core azure_identity
```